**Skill: definition and contrast**

"Skill" in Claude Managed Agents (beta) names a reusable resource, based in the filesystem, that carries domain-specific workflows, context and best practices. It loads on demand. A prompt serves a different purpose: it gives conversation-level instructions for a one-off task. Because a skill persists as a resource, the guidance inside it does not have to be provided again in each new conversation.